**How a model-as-judge grader gets gamed**

A model-as-judge grader is an LLM that scores an eval's outputs. In a `/claude-api hillclimb` loop on a Claude-powered app, it can end up rewarding a surface pattern that a change happened to introduce, and the score then looks exactly like a breakthrough. The signal to watch is a jump larger than the change could plausibly explain. Such a jump is suspicious first and good news second: spot-check a handful of outputs by hand, show them to the user, and confirm what the judge is rewarding.